# Code review: an invoice generator using the Claude Skills beta

A teammate submitted this Python code, which asks `claude-sonnet-4-6` for a PDF through the Anthropic Python SDK. The pull request adds that the resulting file will be fetched in a later session.

```python
response = client.messages.create(
    model="claude-sonnet-4-6",
    max_tokens=4096,
    container={"skills": [{"type": "anthropic", "skill_id": "pdf", "version": "latest"}]},
    messages=[{"role": "user", "content": "Create an invoice PDF for $500 consulting services"}],
)
```

The comments below apply the guidance in the October 2025 Claude Cookbook Skills introduction.

**Wrong method.** The `container` value, which names the skills to load, is correct, but `client.messages.create()` does not accept it. The call raises `TypeError: Messages.create() got an unexpected keyword argument 'container'`. Skills go through `client.beta.messages.create()` together with a `betas` list.

**Missing tool.** Changing only the method and adding the betas would expose a second failure. With `skills-2025-10-02` sent and no code execution tool, the Claude API answers `BadRequestError: Skills beta requires the code_execution tool to be included in the request.` Every request that uses Skills needs that tool.

**Late download.** Files that a skill generates may have a limited lifetime on Anthropic's servers, so the download belongs directly after creation. If `Error retrieving file: File not found` appears, also verify that the `file_id` was pulled from the response correctly and that the Files API beta, `files-api-2025-04-14`, is among the betas.

The revised request:

```python
response = client.beta.messages.create(
    model="claude-sonnet-4-6",
    max_tokens=4096,
    container={"skills": [{"type": "anthropic", "skill_id": "pdf", "version": "latest"}]},
    tools=[{"type": "code_execution_20250825", "name": "code_execution"}],
    messages=[{"role": "user", "content": "Create an invoice PDF for $500 consulting services"}],
    betas=["code-execution-2025-08-25", "files-api-2025-04-14", "skills-2025-10-02"],
)
```